**Rules for the functions I pass in `tools=[...]` to the Claude Managed Agents session tool runner? Python, keep it short.**

Two rules apply. First, each function carries the same name as the custom tool declared on the agent. Second, it must not block, and neither may `approve()`, the function you write to decide on paused tool calls. Move blocking work into `asyncio.to_thread`.

```python
import asyncio
from anthropic import beta_async_tool

@beta_async_tool
async def run_tests(test_path: str) -> str:  # the agent's tool is "run_tests"
    return await asyncio.to_thread(run_suite, test_path)
```

`run_suite` stands for your own synchronous code. The `beta_async_tool` decorator is imported from `anthropic`, and the decorated function goes to `client.beta.sessions.events.tool_runner(session.id, tools=[run_tests], max_idle=None)`. Run this on the latest SDK, as an older runner can execute a denied call.